On papers, the Optimization Function Selection skill of Anthropic's bio-research plugin says that an abstract should state its evaluation framework implicitly, through word choice. The framework is the standard by which the project should be judged, and each one has its own vocabulary. For basic science the skill lists "reveals," "demonstrates" and "shows that". For technology it lists "enables," "provides" and "makes it possible to". For application it lists "solves," "addresses" and "improves".